A wedding-seating planner splits its work: a coordinator agent asks one subagent to group the guests and another to lay out the tables. The table layout came back wrong, and the developer wants to see the steps that subagent took on its own.

She is attached with `ant beta:sessions connect`, the beta `ant` CLI command for watching a Claude Managed Agents session. In a multiagent session its terminal view follows only the primary thread. That thread includes the messages passing between coordinator and subagents in both directions, so she can read the request and the faulty reply, but not the subagent's own thread.

The browser viewer follows every thread:

```sh
ant beta:sessions connect <session-id> --web
```

This serves the Console's session viewer locally and opens it, so the layout subagent's thread is available next to the primary one.